Priya maintains a Claude Code plugin that formats her team's TypeScript, and she already publishes it as a package on the company's private npm registry. She doesn't want to keep a second copy in a git repository only so colleagues can install it.

A Claude Code plugin marketplace covers this with the `npm` plugin source. A marketplace is defined by `.claude-plugin/marketplace.json`, and each entry's plugin source says where Claude Code fetches that plugin from. The `npm` type takes three fields:

* `package`: a registry package name such as `@<SCOPE>/<NAME>`, a name with a version appended such as `@<SCOPE>/<NAME>@2.0.0`, or an `https` link to the package's tarball file.
* `version`: applies when `package` is a name with no version appended.
* `registry`: a registry URL, for a package that isn't on the default registry.

Priya sets `package` to her package's name and `registry` to her company's `https` registry URL.